**Claude Haiku 5.5: what a refusal leaves you with**

Claude Haiku 5.5 offers neither server-side fallback nor fallback credit, and its list of permitted fallback models is empty. The `fallbacks` field therefore can't reroute a refusal. This setting leaves a declined request declined:

```json
"fallbacks": "default"
```

Supplying a list of models instead returns a 400 error. You can still send your own retry to another model, but it pays the full price of writing that model's cache.